`DELETE /v1/user_profiles/{id}` is the Claude API endpoint that removes a user profile, the Claude Platform record that a developer creates for each end customer. The call erases the profile along with the details you supplied for it, including `name`, `external_user_details`, and `metadata`. Once the delete succeeds, it can't be reversed. Two situations call for it: an end customer closes their account, or an end customer asks you to erase their data.